**The changes I want Claude to review live on a feature branch. In Claude Managed Agents, how do I pick the branch, choose the directory, and pass my GitHub token?**

All three are fields on the `github_repository` resource, which goes in the `resources` array of `POST /v1/sessions` under the `managed-agents-2026-04-01` beta:

```json
{
  "type": "github_repository",
  "url": "https://github.com/owner/repo",
  "mount_path": "/workspace/repo",
  "authorization_token": "ghp_...",
  "checkout": { "type": "branch", "name": "feature-branch" }
}
```

The branch comes from `checkout`, an object with `"type": "branch"` and the branch in `name`. The directory is `mount_path`, so this example places the code at `/workspace/repo`. Your GitHub token travels in `authorization_token`; replace the `ghp_...` placeholder with the real value. The `url` field identifies the repository itself.